**Q: I'd like to import the Foundry SDK's own `package.json` from my TypeScript code. Last time I looked, I didn't see that listed as supported. Has anything changed?**

Yes. Version 1.2.0 of the Anthropic Foundry SDK for TypeScript, released on 2026-12-09, added support for importing `package.json` from each package. It was the sole feature of that release. The Foundry SDK is the `packages/foundry-sdk` package in the `anthropics/anthropic-sdk-typescript` repository, and 1.2.0 is the version where its changelog recorded this support. If you last checked on 1.1.0 (2026-10-22) or something earlier, you were looking at a version from before the change, so upgrade to 1.2.0 to import `package.json`.